**Reading approvals and denials of connector requests**

A denied connector request in Claude Enterprise shows up in the Activity Feed with a `decision` of `dismissed`, whether an owner or an Enterprise Admin API key denied it. An approval made by such a key, using the beta Connectors API, shows `approved`. How many waiting members got their answer is given by `resolved_count`. Both fields belong to the activity called `admin_connector_request_resolved`.